Workspaces are the units held inside a Claude Console organization, the kind used for building with the Claude API. A default workspace is always present. More can be added, such as one for each team or one for each environment, and a workspace that has been added can carry its own members, its own spend limits, and its own rate limits.